A maintenance programmer at a furniture retailer inherits a Zoom assistant whose language model sometimes answers in sentences and sometimes in structured data. He needs one function that tells the two apart without crashing on a malformed reply.

The `parseIntent` function in the Zoom plugin's sample Team Chat bot, published in Anthropic's knowledge-work-plugins repository, does that. If the trimmed reply starts with `{`, the function treats it as structured intent and runs `JSON.parse` inside a try/catch. When the reply is not JSON, or parsing fails, it returns `{ type: 'text_response', message: llmResponse }`.

```javascript
function parseIntent(llmResponse) {
  try {
    if (llmResponse.trim().startsWith('{')) {
      const intent = JSON.parse(llmResponse);
      return intent;
    }
  } catch (e) {
    // Not JSON, regular text response
  }

  return { type: 'text_response', message: llmResponse };
}
```

A reply that opens with a sentence before its JSON does not start with `{`, so it falls through to the text response.